Trivago is a listing in the Claude marketplace on claude.com, found at claude.com/marketplace/plugins/trivago, and it can be added to Claude. It draws on trivago's metasearch, a kind of search that gathers offers from several providers at once. With it, a user can find a hotel and compare the prices that multiple providers charge.